An extra wait before an action runs in a Claude Code auto mode session can come from the safety review. When Claude Code makes its own request to have an action checked, it sends part of the transcript plus the action that is waiting, and execution begins only after that round-trip. The reviewer is the auto mode classifier, a model that evaluates actions instead of prompting you. It may be a different model from your `/model` selection.